**Getting a 400 when our second service resumes a chat containing an MCP screenshot. It runs `mcp-client-2025-11-20`. Related?**

Yes, the header is the cause. In Claude's MCP connector (beta), a request that has an image inside an `mcp_tool_result` block returns a 400 error under any `mcp-client` header other than `mcp-client-2026-11-21`. Every service that continues the conversation has to keep sending that version. Replace the older header instead of adding to it, because combining `mcp-client-2026-11-21` with another `mcp-client` header also returns a 400.

Two more rules apply when you resume. Send the assistant message back unchanged, with its image blocks intact. Also budget for those pictures: images you send back count toward the request's image limits.